**Claude Sonnet 5.5 as a starting model for Claude Sonnet 5.6**

Claude Sonnet 5.5 has a shorter path to Claude Sonnet 5.6 than the other starting models, all of which need more steps. It does have one step of its own: on the Claude API, move heavy traffic gradually. The biggest changes from Claude Sonnet 5.5 are that thinking can't be disabled and that edits to earlier turns return errors by default. Default effort drops from `high` to `medium`, and the price per token is the same.